An associate named Elena has operating profit forecast for each year and is tempted to discount net income instead. Her senior analyst tells her to work out the right cash figure first.

That figure is unlevered free cash flow (UFCF), and the valuation reference of the initiating-coverage skill in Anthropic's financial-services repository builds it this way:

```
EBIT
× (1 - Tax Rate)
= NOPAT (Net Operating Profit After Tax)
+ Depreciation & Amortization
- Capital Expenditures
- Increase in Net Working Capital
= Unlevered Free Cash Flow (UFCF)
```

Elena taxes EBIT to get NOPAT, adds depreciation and amortization, and subtracts capital expenditures and any increase in net working capital. The same reference lists using net income rather than unlevered FCF as a common pitfall of Discounted Cash Flow analysis.